After reading that Claude Code could now respond to things happening on connected servers, a graduate student in computational biology had two questions. Did her Pro subscription qualify, and was the behavior already switched on in her terminal?

Her plan qualifies. MCP event subscriptions in Claude Code, announced on December 15, 2026, are a beta on the Pro, Max and Ultra plans. The feature lets Claude Code subscribe to events from Model Context Protocol (MCP) servers that offer them, and Claude can act on an event when it arrives.

The beta is opt-in, so holding an eligible plan is only the first requirement and she has to choose to enable it. She does that by starting Claude Code v2.1.345 or later in a local terminal with the environment variable `CLAUDE_CODE_EXPERIMENTAL_MCP_EVENTS=1`.